**Support reply: "We removed the repository, but Claude can still write to it"**

> We took `acme/billing` out of our Bundle's write access list with the Claude Tag API, and the update succeeded. Claude can still write to it from one Slack channel. Is the API broken?

Hello Tomás,

A successful update (in the beta Claude Tag API for Claude Enterprise organizations) changes one Bundle's lists, and access can outlast that change in several ways.

Start with the channel's other Bundles. A session gets write access when any one of its Bundles grants it, and a read-only grant in another Bundle doesn't override that. Bundles that Claude Tag manages count as well, including the channel's own Bundle. This is the first thing to check in your case.

Timing comes next. Running sessions do receive a repository update, though not immediately. A session also holds on to whatever it had already copied from the repository.

Then read your Bundle again with Get Bundle Repositories. In claude.ai, a person can give one repository both write and read-only access, and a read shows such a repository only in the write access list. After a removal from that list alone, it surfaces in the read-only list. That remaining access isn't write access, but ending both kinds takes one request with both lists, neither naming the repository:

```json
{
  "repositories": ["acme/web"],
  "read_only_repositories": ["acme/docs"]
}
```

For future removals, know that a read omits some access altogether: access to a personal account's repositories, and access through a GitHub Enterprise host that uses a port other than 443 or is set up twice. Either can be write access. Clearing both lists through the API leaves it in place, so change it in claude.ai.